**`published_artifacts_created_count` in Get Artifact Activity responses**

`published_artifacts_created_count` is a number on each row returned by the Claude API endpoint `GET /v1/organizations/analytics/artifacts`. Of the artifacts created in that row's bucket on the requested day, it counts the ones that have been published. For Claude Code and Cowork artifacts, published means open to anyone with the link. The value never exceeds `artifacts_created_count`, the bucket's total of created artifacts.